In `STATES.md`, the Medicaid policy checklist of the `anthropics/healthcare` fraud-detection skill, Hawaii's Med-QUEST FFS (fee-for-service) Provider Manual is listed as 21 per-chapter PDFs on one flat index. The checklist calls the manual residual because Hawaii is mostly a managed-care state. New Hampshire's MMIS portal offers Volume I plus 30 Volume II PDFs organized by provider type, but it has no standalone Physician, DME or Pharmacy manual.